One plugin marketplace is read with GET and changed with POST at /v1/organizations/plugin_marketplaces/{marketplace_id}, while the organization's collection is read with GET at /v1/organizations/plugin_marketplaces. The Anthropic Go SDK maps these to `Get`, `Update` and `List` on `client.Organization.PluginMarketplaces`. Reading or changing by ID yields `*anthropic.PluginMarketplace`, and listing yields `*pagination.PageCursor[anthropic.PluginMarketplace]`. The `body` value below is a prepared `anthropic.OrganizationPluginMarketplaceUpdateParams`.

```go
var getQuery anthropic.OrganizationPluginMarketplaceGetParams
m, err := client.Organization.PluginMarketplaces.Get(ctx, marketplaceID, getQuery)

m, err = client.Organization.PluginMarketplaces.Update(ctx, marketplaceID, body)

var listQuery anthropic.OrganizationPluginMarketplaceListParams
page, err := client.Organization.PluginMarketplaces.List(ctx, listQuery)
```